Marta runs operations for a chain of home goods stores. Two small AI trials went well last quarter, and the board now asks what it will take to spread that success across the whole company. She wants a short list to bring to the meeting.

Anthropic's Enterprise AI Transformation Guide for Retail addresses this in Step 3, titled "Scale impact." The guide says that moving from successful pilots to enterprise-wide transformation requires three things. The first is structured training programs that build genuine AI capability. The second is centers of excellence, specialized teams that sustain and expand AI capabilities, which should include domain experts from merchandising, marketing and operations. The third is governance that scales with adoption while maintaining brand consistency and customer privacy. Marta can organize her plan around training, a cross-functional team and governance.